An LLM gateway, as Claude Code uses the term, is a proxy that an organization operates between Claude Code and the model provider. The gateway has its own credential, issued by the organization. For as long as that gateway credential is active, Claude Code authenticates with it and sets aside the developer's personal claude.ai login.